Thousands of delivery-status questions per hour reach a parcel carrier's messaging line, and customers abandon the chat if replies lag. The carrier runs services on more than one cloud and wants one model it can call from each. Claude Haiku 5.5 fits: Anthropic launched it on October 7, 2026 as its most capable model tuned for high-volume and latency-sensitive work. The model ID is `claude-haiku-5-5`.

It has a 1M token context window and 128k max output tokens, and it supports adaptive thinking with the effort parameter. At launch it was available on the Claude API, Claude in Amazon Bedrock, Claude Platform on AWS, Claude Models on Google Cloud (Google managed), and Claude in Microsoft Foundry. If the carrier already has code for Claude Haiku 4.5, it should test before switching, since that code can break on Claude Haiku 5.5.